# Troubleshooting: Claude Code voice dictation is missing or will not record

Voice dictation, enabled with `/voice` under a Claude.ai account, turns speech into prompt text in the Claude Code CLI. The entries below cover environment problems and one false alarm.

## `/voice` prints an install command on Linux

Claude Code records through a built-in native module on macOS, Linux, and Windows. When that module cannot load on Linux, Claude Code tries `arecord` from ALSA utils or `rec` from SoX. The install command appears only when neither tool is available. Run the printed command, which targets your package manager.

## Dictation fails inside WSL

Check whether WSLg is present, since dictation in WSL depends on it. WSL2 includes WSLg when installed from the Microsoft Store on Windows 10 or 11. Where WSLg is unavailable, as on WSL1, start Claude Code in native Windows instead.

## Dictation fails on a remote machine

SSH sessions and cloud sessions are unsupported because the feature needs a local microphone. Start Claude Code on the machine that has the microphone.

## The `hold space to speak` hint is gone or looks wrong

A missing hint does not mean that dictation is off. The input footer shows it only when these conditions hold:

- The session is one of the first three with dictation enabled.
- The prompt is empty.
- No custom status line is configured.

If the hint names a different key, it is reflecting your current `voice:pushToTalk` binding. If it says "hold" while you are in tap mode (tap to start, tap to send), that is expected, because both modes share the same hint text.